**Q: After `cma-dispatcher` rotated a sandbox's nonce, a pod that has a nonce is being turned away when it asks for work. Why would a pod from the right Sandbox be refused?**

A: Check when the pod was built. On the direct path (`-claim-mode direct`), a restarted `cma-dispatcher` (anthropics/anthropic-cli) no longer holds the nonces that sandbox pods present to `GET /work-item`. To re-arm a Sandbox it keeps, it writes a fresh nonce Secret and points the fetch container, the container that collects the work item, at that Secret. A pod built before the fetch container was repointed presents a nonce the dispatcher doesn't hold, so the request is refused. The pod resumed after the re-arm is the one that starts with the new nonce.